**I just created a custom role in Claude Enterprise and haven't touched its Models tab. What model does it start on? Also, why can't I pick the model I want?**

An untouched role follows the organization. In the Models tab of the custom role editor on Claude Enterprise plans, Default model is set to "Organization default" unless you choose a specific model, so the role's members start on the default set for the whole organization.

For your second question, only models that the role has access to can be selected as its default. If you can't select a model, check the role's access to it. Once you choose a specific model and click "Save role," it takes precedence over the organization default for members assigned to that role.